An invoice-parsing script coaxes structured output from Claude Haiku 4.5 with an old trick: it types the opening curly brace on the model's behalf and lets the model carry on from there.

The technique is called assistant prefill: the `messages` list ends with an assistant turn for the model to continue. When moving Messages API code to Claude Haiku 5.5, replace it, so that `messages` ends with a user turn. Before:

```json
"messages": [
  { "role": "user", "content": "Extract the invoice fields: ..." },
  { "role": "assistant", "content": "{" }
]
```

After, with `model` set to `claude-haiku-5-5`, the request for the format moves into the user's message:

```json
"messages": [
  { "role": "user", "content": "Extract the invoice fields as a JSON object only: ..." }
]
```

Any code that glued the brace back onto the reply should be removed as well.